Suppose a buyer at an outdoor-gear retailer faces dozens of items running short and only has time for the most pressing ones. The `weekly-report` skill in StockPilot, the Code with Claude 2026 workshop project from Anthropic's anthropics/cwc-workshops repository, handles this by capping and sorting its Low Stock table:

```markdown
## Low Stock (below reorder point)
| SKU | On hand | Reorder pt | Days cover | Action |
...top 15 by urgency (lowest days_cover first)...
```

A SKU qualifies when it is below its reorder point. Of those, only the top 15 by urgency appear, and urgency is read from days of cover, computed as `on_hand / avg_daily_sales`. The item with the lowest `days_cover` leads the table. Each row shows five columns: SKU, On hand, Reorder pt, Days cover and Action.